Told by the Claude API that a model always thinks, a team that truly needs direct answers has to pick another model. The candidates are five Opus IDs (`claude-opus-4-5-20251101`, `claude-opus-4-6`, `claude-opus-4-7`, `claude-opus-4-8`, `claude-opus-5`), three Sonnet IDs (`claude-sonnet-4-6`, `claude-sonnet-5`, `claude-sonnet-5-5`) and two Haiku IDs (`claude-haiku-4-5-20251001`, `claude-haiku-5-5`). Claude Sonnet 5.6 is absent because its thinking is always on. These ten are the supported models for the feature called turning off thinking.